Making a slide deck involves shaping a story, laying out slides, choosing typography and a visual system, drawing charts and keeping the design accessible. It can also mean research, speaking notes, a redesign or export QA, and the deck may be aimed at investors, sales or marketing strategy. One Claude marketplace listing claims skills for every one of these areas: the plugin called Presentations & Slides Design - Automations.app.